An account manager named Wei has connected his Google account to Claude and is hunting for a menu where he picks which tool to run. He doesn't need to pick the tool himself. With the Google Workspace connectors, he simply asks a question that needs Gmail, Google Calendar, or Google Drive, such as "What did the client and I agree on before Thursday's meeting?" Claude automatically detects which tools the question requires and uses them to respond. Wei also wants to verify the answer before repeating it to his director. Claude's response includes citations that show which emails, calendar events, or documents it used as sources, with links to the originals when available. He can ask follow-up questions to dig deeper into any of those sources.